A public project in Claude, on a Team or Enterprise plan with public projects enabled, is one shared with the rest of the organization. Any other member can find it by browsing or searching the Team tab in the Projects section and can use it to start a chat. Public status does not extend to chats: a user's chats within the project stay private and inaccessible to other members unless that user manually shares them.